**How did Adam Ward show Claude what his weekly digest for account executives should look like?**

He gave it a goal and a model to work towards. The Anthropic field marketer, working in Claude Code, first outlined the aim: a weekly Slack message to each rep on what's happening in marketing and how it would help their customers. Then he wrote a fake weekly update as a template. It opened with a "top three things for the week" list of action items, such as upcoming events or recent content to share with customers, because he knows sales reps are action-oriented. Managers got a separate template for roll-ups, since they typically want a holistic view of their team rather than just individual accounts.